# Choosing query parameters for List Memories on Amazon Bedrock

List Memories, part of the beta Claude API on Amazon Bedrock, returns the memories in one memory store. Four optional query parameters shape the result, and each answers a separate question.

**Do you want the whole store or one part of it?** Leave out `path_prefix` to list everything in the store. Set it to a value such as `/notes/` to receive only memories whose path begins with that prefix. The prefix becomes part of the request URL, so keep secrets and personally identifiable information out of it.

**Do you want every level or only the next one?** The `depth` parameter controls how far below `path_prefix` the listing reaches. With the default of `0`, every memory under the prefix is returned. Choose `1`, the highest value accepted, to see only the direct children. Anything deeper is then grouped into `memory_prefix` items, which are rollup markers instead of individual memories.

**Do you need the content?** When paths and metadata are enough, keep `view` at its default, `basic`, which sets each memory's `content` to `null`. Pick `full` when you need `content` populated, and expect at most 20 items per page.

**How large should a page be?** The `limit` parameter accepts 1 to 100 and defaults to 20. A `memory` item and a `memory_prefix` item each use up one slot. Values above 20 have an effect only outside `view=full`.

| Goal | Query string |
|---|---|
| Inventory of the store in large pages | `limit=100` |
| One level under a prefix | `path_prefix=/notes/&depth=1` |
| Content of everything under a prefix | `path_prefix=/notes/&view=full` |